The Local Falcon MCP server, a plugin in the Claude marketplace, can run geo-grid scans and retrieve the scan reports. A geo-grid scan checks a business's visibility from dozens of surrounding coordinates simultaneously, and the reports come with AI-powered analysis. Its scan tools include `runLocalFalconScan`, `listLocalFalconScanReports`, `getLocalFalconReport`, and `listLocalFalconAutoScans`.